**The `max_list_cost` field of a deployment budget**

`max_list_cost` sits inside the `budget` of a deployment created with `POST /v1/deployments` in the Claude API's beta Managed Agents. It is the maximum list cost that a session may accrue. List price is used regardless of any negotiated discount, which means the cap fires at or before the actual charge. Its `amount` is a string in minor units, so "500" in `USD` is $5.

```json
"max_list_cost": {"amount": "500", "currency": "USD"}
```